**The `/maker-setup` command in the cwc-makers plugin**

The cwc-makers plugin lives in Anthropic's GitHub repository anthropics/claude-plugins-official and provides onboarding for the Code-with-Claude Makers Cardputer kit. Its intended entry point is a slash command, `/maker-setup`, defined in the file `commands/maker-setup.md`. The command is written for one situation: the user owns a Cardputer-Adv from claude.com/cwc-makers, and the device is already connected over USB-C. From that starting point the command covers three jobs, which are fetching the build-with-claude repository, flashing firmware and installing the Claude Buddy apps.

The file opens with frontmatter, a block of settings between two `---` lines. It holds a one-line description and one setting, `disable-model-invocation`, whose value is `true`:

```
---
description: Onboard a Code-with-Claude Makers Cardputer — fetch the build-with-claude repo, flash firmware, and install the Claude Buddy apps.
disable-model-invocation: true
---
```

Below the frontmatter, the command is a numbered list of three instructions for Claude. The device work happens in the second one, which hands over to `m5-onboard`, a skill in the same plugin that the README describes as the full provisioning playbook. Claude is told to invoke that skill and follow it in order to run the onboarding script, with `build-with-claude/` (the local copy of the repository) as the directory it works from:

```
onboard/scripts/onboard.py --apps buddy
```

During this step Claude must pass the download-mode button prompt along to the user. The plugin's README calls that button press, on the back of the device, the one physical step of the onboarding.